**So once Claude has pulled cases and statutes through Midpage, is the idea that I can carry that into actual written work? I'm thinking motions and memos, that kind of thing.**

That is the use that the listing describes. The Claude marketplace page for the Midpage Legal Research plugin says to "Use the research to develop arguments and draft briefs, motions and legal memoranda grounded in primary law." Motions and memos are both named there, alongside briefs and the development of arguments. The material that feeds this drafting is what the plugin connects Claude to: US case law, statutes, regulations and agency guidance. The listing also states that a Midpage account is required.